An integrations developer, Leo, wants to try a remote MCP server that requires signing in. He assumes he must fetch an access token himself and paste it into a header before he can look at any tools.

The MCP Inspector TUI, the Inspector's terminal interface, runs the sign-in for HTTP and SSE servers. Leo loads his catalog, the file that lists his servers:

```bash
mcp-inspector --tui --catalog mcp.json
```

He selects the server and presses `c` to connect. If the server requires authorization, the TUI starts OAuth automatically and opens the authorization URL in a browser. After he completes the flow there, the browser redirect lands on the TUI's loopback listener, a local address that receives the OAuth callback. The connection then finishes on its own, and Leo does not press `c` a second time.